The roadmap template of the `research-start` skill, in the legal-clinic plugin of Anthropic's claude-for-legal repository, includes a notice headed "Cite verification — required before use." It states that the citations were generated by an AI model and have not been verified. Before relying on any case, statute or rule, or including it in client work, the student must run it through Westlaw, CourtListener or the clinic's research platform for accuracy and current good-law status. The notice ends: "Flag unverified citations to your supervisor."